**Checking my reading of the enterprise-search skill: if the agent opens a Glean result, looks it over and decides it's irrelevant, it should report `VIEW`, since it did view it. Right?**

No, that case calls for `DOWNVOTE` or `DISMISS`. The enterprise-search skill, from Anthropic's claude-tag-plugins repository, sends events to Glean's `/rest/api/v1/feedback` endpoint to report whether a result helped. In the skill's usage, `UPVOTE`, `CLICK` and `VIEW` all mean the result was useful: it was read and relied on. `DOWNVOTE` and `DISMISS` mean the result was not useful: it was opened or considered and then rejected. Opening a document therefore does not earn it a `VIEW`. A result that the agent examined and discarded belongs in the negative group.